**Q: If the specialist agents do the research, the selection and the pricing, what's left for the lead agent to do?**

In the multiagent coordinator pattern of Claude Managed Agents (beta), the lead agent is called the coordinator. It decides the order of the steps and the hand-offs between specialist subagents, and it does none of the specialist work itself.

The Claude Cookbook sales-proposal example shows this. The coordinator starts `prospect_researcher` and `pricing_modeler` in parallel. It runs `case_study_picker` only after the researcher reports back, because the picker needs the prospect's priorities to score relevance. It then consults its advisor, a stronger model listed in its roster that it can ask mid-turn, and writes the proposal. The coordinator's system prompt lists the hand-offs, and the `multiagent` field of `client.beta.agents.create` lists the specialists.